A developer at a freight-quoting company keeps a configuration table that maps each environment to its slice of Claude API usage. He wants a sanity check for values pasted into that table, and he has added a special case that leaves the field blank for the organization's original, built-in slice.

On Claude Platform, these slices are workspaces, which separate projects, environments, or teams within an organization. Workspace identifiers use the `wrkspc_` prefix, as in this example:

```
wrkspc_01JwQvzr7rXLA5AGx3HKfFUJ
```

His check can therefore test that a pasted value begins with `wrkspc_`. The special case is unnecessary. The built-in slice is the default workspace, which every organization has, and it carries a `wrkspc_` ID like any other workspace. He can store that ID in the same column and apply the same prefix check to every row.